**Two API calls where one was expected**

A developer pastes Anthropic's Python image example unchanged and notices two printed responses about one picture. Nothing has malfunctioned. The code makes two independent requests to the Claude Messages API, storing the first result in `message` and the second in `message_from_url`. The first delivers the image as encoded data and the second delivers it by web address. Real code keeps just one of those calls, deciding between the `base64` source type and the `url` source type.